`/login`, `/logout` and `/org` are the org commands of the Salesforce Development plugin. `/login` authenticates to a new org via the browser and can optionally set it as the project's default target. `/logout` signs out of one or all orgs and confirms before the destructive action. The underlying Salesforce CLI commands for those two are:

```
sf org login web
sf org logout
```

`/org` shows just the connected org's details: alias, edition, API version, instance URL and username.